A property-management backend should post to a team chat when its agent finishes inspecting several hundred lease files. The developer set up an endpoint and waited for a callback about the batch, but none came.

The batch is a dynamic workflow run in Claude Managed Agents (beta), and its `workflow_run.*` events have no webhooks. They are available in two places: on the stream of the session's primary thread, and in the results of listing the session's events. The backend either reads that stream or lists events periodically.

Events are the client's way to follow a run. It doesn't see the workflow itself or the agent's calls that start and manage runs. The backend notes `workflow_run_id` from `workflow_run.created` and waits for `workflow_run.status_ended`, whose `result.type` is `completed`, `error` or `stopped`. If `workflow_run.error` arrives for the run, it keeps tracking until `status_ended`.